Mei administers Slack for a marketing agency and has been asking teams to guess which channels use Claude the most. The Claude API can report it. Get Token Usage By Dimension (`GET /v1/organizations/analytics/usage`) fills in `group.slack_channel_id`, the Slack channel the usage originated from (for example `C0123ABCDEF`), but only when `slack_channel_id` is in `group_by[]`.

She should expect null in three cases: usage that happened outside Slack, some usage of Claude Tag (the Claude product in Slack) that has no channel recorded, and usage recorded before channel attribution was enabled. A null value therefore does not prove that the usage came from outside Slack, and the named channels may not cover all Slack activity.

Access takes an Admin API key or an API key with the `read:analytics` scope. The endpoint is in beta and is not available to organizations with HIPAA readiness enabled.